**One email, three attachments, and a PDF that isn't read**

A bookkeeper receives an email carrying a Word memo, an Excel sheet, and a PDF invoice. She wants the gist of all three.

The Claude for Outlook add-in (Pro, Max, Team, and Enterprise plans) reads `.docx` and `.xlsx` attachments on the open email inline, without her opening them. "Summarize the attached memo" and "What's in the spreadsheet on this email?" cover the first two files.

PDF attachments are not currently read inline. For the invoice, she saves the file and uploads it through the sidebar instead.

If Claude cannot read even the Word or Excel file, her software version may be the cause. This can happen in Outlook on the web with Chrome or Microsoft Edge at version 137 or earlier, and on Windows when the Microsoft Edge WebView2 Runtime is at version 137 or earlier.